**Q: If two threads in my Managed Agents session run at the same time, the runtime I'm priced on counts both, so it doubles. Right?**

No, overlapping activity from concurrent threads is counted once. In the Claude Managed Agents beta Sessions API, a session's runtime cost is priced on `active_seconds` in the usage object, `BetaManagedAgentsSessionUsage`. That field is the cumulative time in seconds during which the session had at least one thread in running status.

The figure that adds threads together is `stats.active_seconds`, which sums each thread's own active time. Suppose two threads run over the same 60 seconds: that stretch adds 60 to the usage object's `active_seconds` and 120 to `stats.active_seconds`. The runtime cost follows the usage value.